# Mistakes to avoid with Confluence Cloud content bodies

The confluence plugin in Anthropic's claude-tag-plugins repository carries an API reference for Confluence Cloud. Four of its points correct assumptions that an integration might make.

**Expecting to read a whiteboard.** `POST /api/v2/whiteboards` creates one from `{"spaceId","title","parentId"}`, and `GET/DELETE /api/v2/whiteboards/{id}` fetches or removes it, but no body-format parameter exists because whiteboard content isn't readable via REST. The `/direct-children`, `/descendants`, `/ancestors` and `/operations` subpaths provide tree and permission information.

**Calling the synchronous converter.** `/contentbody/convert/{to}` was removed in April 2025. Body formats are now converted only through the v1 call `POST /rest/api/contentbody/convert/async/{to}`, which takes `{"representation","value"}` and answers with `{"asyncId":"..."}`.

**Polling without a limit.** `GET /rest/api/contentbody/convert/async/{id}` reports a `status` of `WORKING`, `QUEUED`, `RERUNNING`, `COMPLETED` or `FAILED`. The reference advises bounding the loop and stopping on `FAILED`, when `error` explains the cause. The converted body appears in `value` once the status is `COMPLETED`, and results stay cached for about 5 minutes.

**Treating storage format as plain HTML throughout.** Storage format is XHTML. Headings, text and lists are ordinary HTML, but macros and resource links use `ac:` and `ri:` namespaced elements:

```xml
<ac:link><ri:page ri:content-title="Other Page" ri:space-key="ENG"/></ac:link>
<ac:link><ri:attachment ri:filename="diagram.png"/></ac:link>
<ac:link><ri:user ri:account-id="ACCOUNT_ID"/></ac:link>
<ac:image ac:width="600"><ri:attachment ri:filename="diagram.png"/></ac:image>
```

In order, these lines link to a page, link to an attachment, mention a user and show an attachment as an inline image.